The site claude.ai is where Anthropic sends people who are looking to chat with Claude, its family of large language models. Its full address is https://claude.ai. It serves a different purpose from the Claude Console at platform.claude.com, which developers use to craft and test prompts in the browser, and from the Claude API, which integrates Claude into applications.